AWS Agents for DevSecOps offers three security actions inside Claude Code. The plugin can scan source code for vulnerabilities, it can run penetration tests against live endpoints, and it can apply fixes that are generated automatically. Each of these is requested through a conversational prompt, with the user staying in the editor throughout.